**Counting locally versus asking Zoom afterwards**

Usage minutes can be measured by the application while a session runs, or retrieved from Zoom once meetings are over. The "Minutes Calculation for Billing" guide in the partner-built Zoom plugin, hosted in the repository anthropics/knowledge-work-plugins, illustrates both approaches.

Local measurement is the guide's Method 3 for the Zoom Video SDK, titled client-side tracking. The SDK application keeps its own record of joins and leaves, and sample `UsageTracker` classes exist for React Native/JavaScript and for Windows/C++. The C++ class derives from `IZoomVideoSDKDelegate`. It overrides `onSessionJoin()`, plus `onUserJoin` and `onUserLeave`, which are handed a user helper and a vector of users:

```cpp
void onUserJoin(IZoomVideoSDKUserHelper* helper,
                IVideoSDKVector<IZoomVideoSDKUser*>* users) override {
    for (int i = 0; i < users->GetCount(); i++) {
        auto user = users->GetItem(i);
        ParticipantUsage usage;
        usage.name = user->getUserName();
        usage.joinTime = std::chrono::system_clock::now();
        participants[user->getUserID()] = usage;
    }
}
```

Here `ParticipantUsage` is the struct holding one participant's record and `participants` is the map that stores it. The JavaScript class also has a way to forward its numbers. Its `reportUsage()` method, intended to run periodically, makes a POST request to `/api/usage` on your own backend, with the output of the totals method `calculateUsage()` as a JSON body.

Retrieval after the fact appears in the guide's Meeting SDK material, which relies on the Zoom Reports API. For a monthly view, `getDailyUsageSummary(year, month)` sends `year` and `month` to `https://api.zoom.us/v2/report/daily`. Each entry of the returned `dates` array has `meetings`, `meeting_minutes` and `participants` fields, which the function totals, and the array itself comes back as `dailyBreakdown`.